`FRONTEND_AESTHETICS_GUIDE.md`, a frontend prompt guide for Claude in Anthropic's archived `riv2025-long-horizon-coding-agent-demo` repository, is divided into four prompt sections. Each is wrapped in its own XML tag, and they appear in this order:

```
<use_interesting_fonts>
<use_interesting_themes>
<use_animations>
<use_creative_backgrounds>
```

The first deals with typography, the second with design themes and color palettes, the third with animation and micro-interactions, and the fourth with backgrounds that establish atmosphere.